Imagine a spoken assistant built on Claude that responds to a question by first calling a tool and only afterward producing text. Stopping the timer at the tool call would record a moment when there is still nothing to say aloud. A voice turn is therefore usually judged by how soon the first text arrives. The `/claude-api latency-optimize` workflow files this under time to first visible output, with the voice-specific rule that a tool call does not count as speech.